Operators who want to run electric vehicle (EV) charging infrastructure from Claude have a plugin for it in the Claude marketplace. It works through the Monta API and links Claude to an MCP server that Monta hosts. The plugin is called Monta, and its listing is found at claude.com/marketplace/plugins/monta. Using it requires Monta API credentials created in Monta Hub.